Browser use and computer use are two separate tools on Claude Platform, and the location of the task decides between them. The browser use tool has member tools that read and act on the webpage itself, and it works without a full desktop environment. That makes it the closer fit for a task confined to webpages. The computer use tool instead gives Claude screenshots plus mouse and keyboard control of a desktop.